The platform owner at a legal-tech startup runs Haiku 5.5 through Claude Code on very large prompts. His contract lists a second set of prices for long prompts, and a single set of rates can't reflect that.

Claude Code's `modelPricing` setting, read from managed settings, handles this with a `longPrompt` object added to the Haiku 5.5 row under `overrides`. The object contains `abovePromptTokens: 100000` along with `input`, `output`, `cacheRead`, `cacheWrite5m` and `cacheWrite1h`. The fragment below goes inside that row, next to the row's ordinary rates. The rate numbers are placeholders to replace with contracted ones:

```json
"longPrompt": {
  "abovePromptTokens": 100000,
  "input": 2,
  "output": 8,
  "cacheRead": 0.3,
  "cacheWrite5m": 2.6,
  "cacheWrite1h": 4.2
}
```

Setting Haiku 5.5's long-prompt rates this way requires Claude Code v2.1.334 or later, a newer release than the v2.1.242 that `modelPricing` itself needs.